An existing customer who signed in with Claude from your product, and for whom you hold a refresh token, might later add your connector and choose **Continue with Claude**. That second sign-in can end the token if it requests the same scope again. Request refresh tokens during sign-ins that begin in your product, and leave `offline_access` out of the `scope` of the sign-in request sent in the connector flow. Signing in with Claude is a Beta Service, so this behavior can change.